**Q: My `anthropic.messages.tool_runner` spans have no `gen_ai.conversation.id`. Doesn't the Anthropic SDK generate one automatically?**

It doesn't for this span. On the OpenTelemetry span for the Messages tool runner's loop, `gen_ai.conversation.id` is the conversation ID that you pass in, and the attribute is absent if you pass none. Supply it with the `conversation_id` option, which these SDK languages spell differently:

| Language | Option |
| --- | --- |
| TypeScript, Java, PHP | `conversationId` |
| C# | `ConversationId` |
| Go | `option.WithOpenTelemetryConversationID()` |

Once the option is set, the value you passed appears as a `string` on the runner span.